**Authentication for `events/subscribe` and `events/unsubscribe`**

`events/subscribe` and `events/unsubscribe`, the webhook methods of the MCP Events Extension proposal (SEP-3415, 2026-10-05), MUST be called with an authenticated principal, meaning an identified subject making the call. Servers MUST reject calls that lack an authorized principal with `Forbidden`. Without a principal in the subscription key, the tuple `(delivery.url, name, arguments)` is guessable, and any caller could unsubscribe another tenant or rotate its secret. An unauthenticated MCP server may offer poll and push delivery, but not webhook.